The Adaptavist Group, founded in 2005, is a Select partner in the Claude Partner Network and is itself a Claude customer. It helps enterprises move from experimenting with AI to governed, production use of Claude, connected to tools their teams already use, such as Atlassian, GitLab and AWS. Adaptavist says it serves half the Fortune 500.